A Claude Code Analytics API call with cURL combines the endpoint URL, query parameters and two headers. This example asks for September 8, 2025, with 20 records per page:

```bash
curl "https://api.anthropic.com/v1/organizations/usage_report/claude_code?starting_at=2025-09-08&limit=20" \
  -H "anthropic-version: 2026-10-21" \
  -H "x-api-key: $ANTHROPIC_ADMIN_KEY"
```

`starting_at` selects the day and `limit` sets the page size. The `x-api-key` header carries the Admin API key, read here from the `ANTHROPIC_ADMIN_KEY` environment variable.